**How to build a different device from the claude-desktop-buddy firmware**

The firmware in Anthropic's GitHub repository anthropics/claude-desktop-buddy runs a desk pet that connects to Claude over BLE (Bluetooth Low Energy). It targets ESP32 with the Arduino framework and, as written, depends on the M5StickCPlus library for its display, IMU and button drivers. A maker who wants different hardware or behavior can proceed as follows.

**1. Read the contract.** Begin with `REFERENCE.md`, which describes the BLE protocol. The repository's CONTRIBUTING.md calls the protocol the stable surface, treats `REFERENCE.md` as the contract, and presents the firmware as only one way of honoring it.

**2. Fork the repository.** Make your own copy to change. CONTRIBUTING.md puts it as "Fork it and make it yours."

**3. Decide what to change.** CONTRIBUTING.md offers four suggestions:

- Use a Pi Pico W in place of the M5Stick.
- Put an e-ink panel where the ASCII pets were.
- House the device in a 3D-printed shell.
- Remove everything except `ble_bridge.cpp` and the JSON parser.

The README notes that using a board other than the M5StickC Plus means a fork that swaps the drivers for your own pin layout.

**4. Keep the result in your fork.** The original repository won't take ports to other boards, so a Pi Pico W version stays in your copy. It also declines new features, new pets and new screens, as well as refactors, style changes and dependency bumps. If you can't tell whether a change would be accepted, CONTRIBUTING.md says it is likely one that won't be.